Sometimes a Java application has to send the Claude API a request parameter that is undocumented or that the installed SDK does not support yet. The Anthropic Java SDK is typed for convenient use of the documented API, but it still allows such values. For a body field, call `putAdditionalBodyProperty`; for a query parameter, call `putAdditionalQueryParam`; and for a header, call `putAdditionalHeader`.